Gross margin should come out higher than EBITDA margin (the margin on earnings before interest, taxes, depreciation and amortization), and EBITDA margin should in turn exceed net margin. Checking a comparable company spreadsheet against that ranking is the margin test, one of the sanity checks in the comps-analysis skill that Anthropic includes in the market-researcher plugin of its financial-services repository. The claim that the ranking always holds by definition is the skill's own.